**`server_tool_use` and `mcp_tool_use`: deferred calls and what they restrict**

`server_tool_use` and `mcp_tool_use` blocks record server tool and MCP connector calls in a Claude Messages API response. Such a block lacks a result if no later block in the same response has its `id` as `tool_use_id`. The API executes that call when your next request arrives. Meanwhile the `user` message is limited to `tool_result` blocks, a limit that also covers an unfinished run of Claude's code. Hold the user's text until a response leaves none of these unfinished.